An application that needs to message a Claude model, or to run an agent session in a managed cloud sandbox, makes HTTP requests to the host `api.anthropic.com`. The full base URL is `https://api.anthropic.com`, and the service behind it follows a RESTful design. Direct model access and Claude Managed Agents (managed infrastructure for agents) are both reached from code through this one service, which Anthropic calls the Claude API.